Unrelated prompts do not need separate batches on the Claude API. A climate summary and a quantum computing explanation can go into the same `client.messages.batches.create` call of the Message Batches API, which processes them asynchronously. This works in the Anthropic Python SDK because `model`, `max_tokens` and `messages` belong to each `Request`, inside its `params`.

```python
def entry(custom_id, prompt):
    return Request(custom_id=custom_id, params=MessageCreateParamsNonStreaming(
        model="claude-opus-5-6", max_tokens=16000,
        messages=[{"role": "user", "content": prompt}]))

client.messages.batches.create(requests=[
    entry("request-1", "Summarize climate change impacts"),
    entry("request-2", "Explain quantum computing basics"),
])
```